Priya runs the internal dashboard for a logistics company that builds on Claude Platform. A row has appeared saying that someone at Anthropic opened company data, and her manager asks two things: when did it happen, and which part of Anthropic was involved?

Both answers are in the activity feed of the Compliance API, `GET /v1/compliance/activities`. The `anthropic_access` activity (the `AnthropicAccess` object) records that an Anthropic employee accessed customer data under a permitted access reason.

```
GET /v1/compliance/activities?activity_types[]=anthropic_access
```

The `accessed_at` field, a string in date-time format, says when the data was accessed. The `accessor_department` field names the team or department of the employee who accessed it. Both fields are optional and can be null, so Priya's dashboard needs a blank state for each column.